**Q: I assumed I had to be accepted into Anthropic's researcher program, or at least talk to someone there, before I could call Claude through the API. Is that right?**

That isn't required. You can reach the Claude model family via the API right away by creating a Claude Console account, and you don't need to contact Anthropic beforehand. Anthropic's External Researcher Access Program serves a different purpose: it supplies free API credits to researchers working on AI safety and alignment topics that Anthropic considers high priority. Acceptance into the program gets you those credits, while API access itself needs only the Console account. You can also buy API credits while an application is waiting for review.